**Q: Which parts of Tines use Claude, and which model runs each one?**

Tines, a workflow automation platform for security and IT teams, integrated Claude into three features, according to Anthropic's case study:

- **Automatic Transform Mode** is powered by Claude Haiku and handles complex data transformations without code.
- **Workbench** is powered by Claude Sonnet and is Tines' universal AI copilot in a secure chat environment.
- **Agents** is powered by Claude Sonnet and enables fully or partially agentic workflows with reasoning and tool use.

Haiku therefore covers one feature and Sonnet covers the other two. Tines accesses Claude in Amazon Bedrock.